Which Claude model IDs can an application use if it needs to pick a turn back up after a pause? There are 14. From Haiku there is `claude-haiku-5-5`, and from Sonnet there are `claude-sonnet-5`, `claude-sonnet-5-5` and `claude-sonnet-5-6`. The Opus options are `claude-opus-4-8`, `claude-opus-5`, `claude-opus-5-5` and `claude-opus-5-6`. Mythos contributes `claude-mythos-5`, `claude-mythos-5-1` and `claude-mythos-5-2`, while Fable contributes `claude-fable-5`, `claude-fable-5-1` and `claude-fable-5-2`. These are the models supported by Resumable Messages, which is in beta on the Claude API.